# Briefing: "Add connectors from your terminal" (Dec 3, 2026)

**The announcement.** The claude.com changelog published an entry titled "Add connectors from your terminal" on Dec 3, 2026. It states that people on paid plans can now add a remote MCP server to their claude.ai account right from the terminal in Claude Code. A server added to the account in this way is a connector. The entry is filed under the Plugins feature, the CLI surface and the Engineering department.

**The mechanism.** The addition is made with the `--web` option:

```
claude mcp add --web
```

A user runs this command with two inputs, a name and the `https://` address of the remote server.

**Where the connector is kept.** According to the changelog, "The connector lives on your account, so your Claude Code configuration stays the same, and it works in both claude.ai and Claude Code." The command is typed in Claude Code, but what it adds belongs to the claude.ai account, and the one connector serves both products.

**What organizations should know.** Team and Enterprise plans carry an extra rule about which servers a person can connect. People on those plans connect the servers that their organization has added. Owners are able to add other servers.